A backend developer working on an online ticketing service already builds her terminal tools with the Go toolchain. She wants a command-line way to reach the Claude API, and she would like to compile it from source as she does with everything else.

Anthropic's `ant` CLI supports this through `go install`, provided Go is version 1.26.11 or later:

```bash
go install github.com/anthropics/anthropic-cli/v2/cmd/ant@latest
```

The command puts the `ant` binary in `$(go env GOPATH)/bin`. That directory has to be on `PATH`, the list of directories that the shell searches for commands. If it is missing, she adds it:

```bash
export PATH="$PATH:$(go env GOPATH)/bin"
```

Running `ant --version` then checks the installation.